**Q: What is Bubble, the company in Anthropic's customer stories, and how big is it?**

A: Bubble is a no-code AI app development platform, meaning that people use it to build applications without writing source code. Its Claude customer case study lists it as a startup in the software industry, located in North America. According to that case study, Bubble has more than six million users, and together they have built more than seven million apps, counting both web apps and native mobile apps. Bubble's AI agent is powered by Claude and builds in the company's own visual development language.